**Same host, new scheme, no key (Ruby)**

Imagine a gateway that answers `http` requests by redirecting them to `https` on the identical host. The Anthropic Ruby SDK follows the redirect, and under Claude API version `2026-10-21` the second request has no API key. The SDK treats that hop like any redirect to another origin and strips one header there. Since this API version's SDK release, the stripped header is the one that holds the key: `Authorization`.